A rate limit hit a parcel-locker company at 9 a.m., just as two timed agents came due. The daily maintenance digest started a few minutes late. The occupancy check, set for every 20 minutes, never started its 9 a.m. run, and the developer suspects a bug.

Both outcomes match how a self-hosted Claude Managed Agents server handles scheduled deployments, which run agents at set times. When a run meets a temporary error such as a rate limit, the server retries every 2 minutes for up to an hour. That is what rescued the daily digest. A schedule that runs more often than hourly gets no retries, so the 20-minute check lost that run.

If retries matter more than frequency for the occupancy check, moving it to an hourly or less frequent schedule makes it eligible for them.